**Q: What do I see if I send a mid-conversation effort change to a Claude model that can't handle it? I want my error handling to recognize it on both the Claude API and Bedrock.**

You get a 400 error, and the text depends on the platform. A model without per-message effort (the beta feature that sets effort through a system message), such as Claude Fable 5, returns:

```
output_config.effort requires a model that supports per-turn effort; this model does not
```

Amazon Bedrock answers differently. There, those models return `Extra inputs are not permitted`, and Claude Opus 5 does too, even though it supports the feature on the Claude API. A missing beta header produces an error with that same phrase, so on Bedrock check both the model and the beta value.